Suppose you want flaky tests found and fixes proposed across a codebase, using a Claude API agent that fans out to subagents. Open a shell at the repository root, because the example is meant to be started where its agents should work. Confirm first that you accept exposing this directory and environment, since model-written bash commands will run there unsandboxed. Then pass the request as an argument to the Python orchestration mode example, `orchestration_mode.py`:

```bash
python orchestration_mode.py "Review this repository for flaky tests and propose fixes."
```